**My request with `budget_tokens` ran fine on Claude Opus 4.6. After I changed the model to Claude Opus 4.7, it fails with a 400. What broke?**

You're using manual extended thinking, which is `type: enabled` plus a `budget_tokens` value. Claude 4.7 and later models don't support it, and the Claude API answers with a 400 error. Claude Opus 4.6 accepted it as a legacy option, which is why the request used to work.

Switch to adaptive thinking, where Claude determines when and how much to think, and drop the budget. In Python:

```python
import anthropic

response = anthropic.Anthropic().messages.create(
    model="claude-opus-4-7",
    max_tokens=16000,
    thinking={"type": "adaptive"},
    output_config={"effort": "medium"},
    messages=[{"role": "user", "content": "Plan a no-downtime move of a 2 TB orders table."}],
)
```

The `effort` value in `output_config` now steers thinking depth.